`agent.tools` and `agent.mcp_servers` are editable on an existing session in Claude Managed Agents (beta) through `sessions.update()`. The edit can cover permission policies as well as per-tool web settings like `allowed_domains` and `blocked_domains`. New domain lists hold for the remainder of the session. The call requires the session's status to be `idle`, meaning the agent has stopped working and awaits input. Both arrays are replaced in full, so each update has to include every entry the session should keep.